**How many minutes does `low` effort shave off a Claude Fable 5 search task?**

In Anthropic's DeepWideSearch measurement, about three and a half per problem. Claude Fable 5 took 4.5 minutes per problem at `low` effort and 7.9 minutes at its default effort.

DeepWideSearch is an information-seeking benchmark of 220 questions across 15 domains. Each question requires collecting many rows of data and also multi-hop retrieval, where one lookup depends on the result of another. Anthropic ran each configuration three times, on August 2, 2026 for these two settings. At `low`, Fable 5 also matched an orchestrator with a Claude Sonnet 5 worker at 29% lower cost. The timings describe this model on this benchmark, so measure your own tasks for a figure that fits them.